**Does the transparency log widen Access Transparency's coverage or get events to me sooner?**

No on both counts. The transparency log (beta) leaves what Access Transparency covers unchanged, and it does not alter when events arrive on your Activity Feed. Its claim is about integrity after the fact: whatever Anthropic committed to your organization's log has not changed since. Two things sit outside that claim. The log does not prove that every access was recorded, so an access that never produced an event would not be revealed by verification. It also does not prove that a recorded event accurately describes the access, because the proofs compare an event with what was committed rather than with what happened.